Five Opus models, three Sonnet models and one Haiku model are listed as able to return up to 300k output tokens in a batch request. The lone Haiku entry is Claude Haiku 5.5. Sonnet is represented by Claude Sonnet 4.6, 5 and 5.5, and Opus by Claude Opus 4.6, 4.7, 4.8, 5 and 5.5. Reaching that limit is a beta feature that takes the Message Batches API together with the header `output-300k-2026-03-24`.